**Extending the Retriever with new search methods**

The `Retriever` design for hybrid retrieval-augmented generation (RAG) search in Claude Academy's "Claude with Amazon Bedrock" course is modular. Each search index it wraps, including `VectorIndex` and `BM25Index`, implements the same interface: `add_document()` and `search()`. A new search method can join the pipeline on the condition that it implements those two methods as well. Candidates include a different embedding model, a specialized domain search, or any other retrieval technique.